Each season, a youth-soccer league's scheduling service needs a fresh place for its agent's notes and a way to retire last season's. The service is a low-code workflow that can only fire HTTP requests.

Claude Managed Agents memory stores, collections of text files that persist across sessions, are reachable over raw HTTP under `/v1/memory_stores`:

```
POST   /v1/memory_stores
POST   /v1/memory_stores/{memory_store_id}/archive
GET    /v1/memory_stores/{memory_store_id}/memories
```

The first creates a store, the second archives one, and the third lists its memories. The feature is in public beta, so requests carry the `agent-memory-2026-07-22` beta header; sending `managed-agents-2026-04-01` alongside it returns a 400.

Archiving has no undo. An archived store can't be attached to new sessions and rejects new memory writes, although its memories can still be read and deleted through the API. The league archives only once the season's sessions have finished writing.